`client.beta.agents.create` belongs in setup code, not in the request path of a TypeScript application that uses Claude Managed Agents. An agent is a persistent object: it is created once, and the ID that the call returns is saved. From then on, each `client.beta.sessions.create` call receives that saved ID. Placing the create call inside a request handler is a mistake even when the agent has to be provisioned programmatically.

```typescript
// Request path: reuse the saved IDs
const session = await client.beta.sessions.create({
  agent: storedAgentId,
  environment_id: storedEnvironmentId,
  async_tools: { type: "enabled" },
});
```